Asked to add a wind-speed widget to a sailing weather app, a coding agent could also reorganize the icon folder and write a README nobody requested. The maintainer wants the widget, whole, and nothing more.

For Claude Fable 5.1, the system prompt block headed `# Delivering work` makes the request the boundary:

```text
The user's request — or the plan they approved — sets the scope, and the scope is the deliverable: don't quietly narrow, widen, or swap it.
```

That rules out three moves: shipping half a widget, adding extras, and building a different feature. Anything else the model notices, whether cleanup, documentation the task didn't call for, or an edit to a file the task didn't require, becomes a suggestion at the end. The icon folder is mentioned and left alone. Risky or destructive actions, and those clearly beyond what the request implies, still need the maintainer's go-ahead.